**Q: I've been reading about AI helping attackers and got curious about the other side. Has Anthropic worked with any outside lab on protecting critical infrastructure?**

Yes. Anthropic partnered with Pacific Northwest National Laboratory on this problem. The two organizations explored how AI can help defenders of critical infrastructure find and fix vulnerabilities before attackers do. Anthropic described the work in an article dated January 8, 2026, titled "Experimenting with AI to Defend Critical Infrastructure." As that title indicates, Anthropic presented the partnership as an experiment in using AI for defense.